A member of a Claude Team or Enterprise plan who wants to show a chat to an outside contact can't do it with a link that is open to everyone. Chats shared on those plans can be seen only by signed-in members of the same organization. The option that lets anyone with the link view a chat snapshot is the public link, and it belongs to the Free, Pro, Max, and Ultra plans.